**A graded investment thesis from four parallel sub-agents**

A graded investment thesis is the output of an M&A research team built on Claude Managed Agents in one of Anthropic's Code with Claude workshops. To produce it, a coordinator agent hands work to four research sub-agents running in parallel, consults a memory store for lessons from prior deals, and connects to Linear through MCP. A chat-first UI streams each event and each gated tool call. The workshop is "Deal Desk", and its directory in `anthropics/cwc-workshops` is `production-ready-agent/`.